# The Three Brand Voice Skills Compared

Brand Voice, Tribe AI's plugin for Claude Cowork, has three skills, the components that provide domain knowledge and orchestrate its workflows. They share a layout and differ in subject.

## What they have in common

All three contain a `SKILL.md` and a `references/` folder, and each folder holds two files. The arrangement reflects a design decision that the plugin's README calls progressive disclosure: "frontmatter is lean, SKILL.md is focused, detail lives in references/".

## Where they differ

| Skill | What `SKILL.md` orchestrates | Files in `references/` |
|---|---|---|
| `discover-brand` | Discovery | `search-strategies.md`, `source-ranking.md` |
| `guideline-generation` | Generation | `confidence-scoring.md`, `guideline-template.md` |
| `brand-voice-enforcement` | Enforcement | `before-after-examples.md`, `voice-constant-tone-flexes.md` |

For discovery, the reference material concerns finding and ordering brand materials. `search-strategies.md` gives query patterns specific to each platform, and `source-ranking.md` sets out the ranking algorithm and its categories.

The generation skill keeps a method and a format. Its scoring methodology is in `confidence-scoring.md`, and `guideline-template.md` is the full output template.

Enforcement pairs examples with a framework. `before-after-examples.md` shows transformations by content type, while `voice-constant-tone-flexes.md` holds a tone matrix and the "We Are / We Are Not" framework, which the README says gives Claude a clear operating boundary.